# Storefront and portal compared in the ACME Travel example

The travel example of Anthropic's anthropics/commerce-agents repository offers a storefront for shoppers and a portal for the merchant. Both use one API on port 8001, and they differ in launch flag, configuration, presentation tool and data.

| | Storefront | Portal |
|---|---|---|
| Launch | `python scripts/run_demo.py travel` | `python scripts/run_demo.py travel --merchant` |
| Web port | 3001 | 3101 |
| Presentation tool | `present_itinerary` | `present_occupancy_calendar` |
| Registered in | `api/itinerary.py` | `api/occupancy.py` |

Running `python scripts/run_demo.py travel --all` brings up both web apps over a single API.

**Configuration.** `api/agent_config.py` holds one config per agent. The shopping config requests `travel_date` on dated searches and includes a `domain_rules` line about naming places. The merchant config puts `nightly_rate` into `price_bearing_fields` and `listing_update_blocked_fields`.

**Where displayed content comes from.** An itinerary fills every day from products the session has seen, and records its night structure through `note_trip_plan`. For the occupancy calendar, the agent names just the stays and a window of dates, while all of the numbers come from `get_occupancy_calendar`.

**Fixtures.** The storefront reads `catalog.json`, `users.json`, `orders.json`, `policies.json` and `memory-seed.json` from the example's `data/` folder. The portal reads `merchant_metrics.json`, `merchant_campaigns.json` and `merchant_messages.json`. One file is shared: `merchant_occupancy.json` drives the portal's calendar and also the storefront's count of remaining rooms.